Approving tool calls from Python in Claude Managed Agents (beta) involves a decision function and a record of what has been answered. The developer supplies `approve()`, which consults a person or a custom rule and should refuse when nobody is attending. A set named `confirmed` holds the event IDs already confirmed in the session. For each tool-use event in the stream loop, the outcome goes out as a `user.tool_confirmation` event:

```python
if event.evaluated_permission == "ask" and event.id not in confirmed:
    confirmation = {
        "type": "user.tool_confirmation",
        "tool_use_id": event.id,
        "result": "allow" if approve(event) else "deny",
    }
    client.beta.sessions.events.send(session.id, events=[confirmation])
    confirmed.add(event.id)
```